A grant-writing assistant lets users go back and correct an earlier message, then continue the same conversation. On Claude Fable 5.2, each correction makes the next request fail with a 400, and the product owner doesn't want to remove the edit button.

The failure comes from the prefix check: a `thinking` block's `signature` records the conversation before it, and replaying the block after that conversation changes is a mismatch. Claude Fable 5.2 and Claude Mythos 5.2 enforce this on every account, so leaving the setting out doesn't help.

For a request that replays blocks over an edited history, one value avoids the error:

```
prefix_mismatch_behavior: "drop_block"
```

The API then drops the blocks that failed the check, with reason `prefix_binding_mismatch`, and the request goes ahead without them. The cost is the reasoning in those blocks. Both `"error"` and an unset field give a 400 on these two models.